**Tool list for the Carta integration in Claude?**

Carta's listing on the Claude marketplace names nine tools for the integration, in this order:

- `welcome`
- `discover`
- `fetch`
- `list_contexts`
- `set_context`
- `list_accounts`
- `get_current_user`
- `cap_table_chart`
- `cap_table_healthcheck`

Two of the nine, `cap_table_chart` and `cap_table_healthcheck`, mention the cap table in their names, and another pair, `list_contexts` and `set_context`, refer to contexts. The listing gives the tools by name alongside its description of what cap table customers, investors and Carta Law clients can do with Carta data in Claude.